Keeping a single source of truth for settings is why code throughout Anthropic's computer-use-best-practices quickstart (claude-quickstarts repository) reads its values as `cfg.<field>`. That `cfg` object is the active configuration instance, `constants.cfg`. A developer looking for any tunable knob of the macOS agent will find it defined in one file, `constants.py`, as a field of the `Config` dataclass.